# How to ship a formatting hook in a Claude Code plugin

A Claude Code plugin can carry its own hooks, the handlers that run automatically on session events. These steps add one that formats code after Claude writes or edits a file.

1. Put the script inside the plugin, at `scripts/format.sh`.
2. Create `hooks/hooks.json` in the plugin. Plugin hooks are defined in this file.
3. Add the configuration:

```json
{
  "description": "Automatic code formatting",
  "hooks": {
    "PostToolUse": [
      {
        "matcher": "Write|Edit",
        "hooks": [
          {
            "type": "command",
            "command": "${CLAUDE_PLUGIN_ROOT}/scripts/format.sh",
            "args": [],
            "timeout": 30
          }
        ]
      }
    ]
  }
}
```

4. Enable the plugin. Claude Code then merges the plugin's hooks with your user and project hooks.

The top-level `description` field is optional, so the file is valid without it. The `PostToolUse` event and the `Write|Edit` matcher make the script run after Write or Edit tool calls.

`${CLAUDE_PLUGIN_ROOT}` resolves to the plugin's installation directory, which makes it the right base for a script that ships with the plugin. If the formatter has dependencies or keeps state that should still be there after a plugin update, store them under `${CLAUDE_PLUGIN_DATA}`, the plugin's persistent data directory.

Claude Code hook commands come in exec form and shell form. Choose exec form where you can whenever the command includes a path placeholder. If you write the command in shell form, surround every placeholder with double quotes, for example `"${CLAUDE_PLUGIN_ROOT}"/scripts/format.sh`.